**I'm writing error handling for IP allowlist updates. Which 400 codes cover bad entries, size, and org type?**

These codes appear in `error.details.error_code` on the Claude Admin API's IP allowlist endpoints (beta, header `admin-ip-allowlist-2026-10-22`):

- `ip_allowlist_duplicate_range`: two entries are the same network. Keep one entry for the network returned in `ip_range`.
- `ip_allowlist_range_too_broad`: an added range is broader than `/8` (IPv4) or `/32` (IPv6). Split the range returned in `ip_range` into narrower ones.
- `ip_allowlist_too_many_ranges`: the list would grow past 1,000 ranges. Remove or combine some.
- `ip_allowlist_too_many_changes`: the request makes more than 450 changes. Use several requests.
- `organization_type_not_supported`: the endpoints don't serve this organization type, for example one no longer on Claude Enterprise. Use a credential from a Claude Console or Claude Enterprise organization.